**Does "zero data retention" on the Claude API literally mean nothing is ever kept, no exceptions?**

Not quite. Under legacy zero data retention (Legacy ZDR), Anthropic does not store customer prompts or responses at rest once the API response has been returned. That promise has a stated exception: storage can occur where needed to comply with law or to combat misuse.

Notice the scope as well. The commitment concerns prompts and responses, and it applies to the features the arrangement covers, which Anthropic's feature eligibility table lists. For what Anthropic still retains under a ZDR agreement, read its zero data retention article on `privacy.claude.com`.